**My practice profile is set to plaintiff. Will subpoena-triage switch to helping me issue subpoenas?**

It won't. The subpoena-triage skill in claude-for-legal's litigation-legal plugin describes itself as inherently defensive, with a respond/object/comply posture. Claude reads the `## Side` section of your practice profile, but the framing stays "subpoena served on us, how do we respond." The skill points out that plaintiffs commonly receive subpoenas too, such as witness subpoenas and third-party requests aimed at the plaintiff's own records. For defense users, which the skill calls typical, the framing already matches the default. When a particular matter has a different posture from the user's default side, Claude is told to ask the user to confirm the posture before going further.